**Q: The closing-checklist skill wants attorney review before certifying, but I don't have a lawyer. Does it say where to find one?**

Yes. The gate that precedes a "ready to close" certification in the closing-checklist skill, from Anthropic's claude-for-legal corporate-legal plugin, tells non-lawyers who need an attorney, solicitor, barrister or other authorised legal professional to contact their professional regulator for a referral service. It names these bodies:

- United States: the state bar.
- England & Wales: the SRA or the Bar Standards Board.
- Scotland, Northern Ireland, Ireland, Canada or Australia: the Law Society.
- Elsewhere: your jurisdiction's equivalent.